**Q: A colleague told me you can manage OpenAI's ads from Claude using OG Ads Manager. Is that true?**

Your colleague is right. OG Ads Manager, a plugin in the Claude marketplace, includes a component called chatgpt-ads, which covers ChatGPT Ads (OpenAI Ads) with Opus Growth. Its listed scope starts with connecting an ad account and extends to campaigns, ad groups, context hints, bids and chat card ads. Spend limits, conversion pixels and events, and insights are also named. Per the listing, connection links and data reads run without a preview, whereas changes to the ad account are previewed and need your confirmation.